A beekeeping cooperative's developer turns hive inspection notes into newsletters from the terminal. She searches the tool's options for a mode switch that says "go through Google Cloud". Her shell already defines the general Google project variable, and she assumed that would be enough.

In the `ant` CLI (use 1.43.0 or later), the settings themselves do the switching. `ant` uses Claude Models on Google Cloud (Anthropic managed) as soon as the project, the workspace ID or the location is set, by variable or by flag. `GOOGLE_CLOUD_PROJECT` alone does not cause the switch.

```bash
export ANTHROPIC_GOOGLE_CLOUD_PROJECT=hive-notes
export ANTHROPIC_GOOGLE_CLOUD_WORKSPACE_ID=wrkspc_...
```

The flags `--google-cloud-project` and `--google-cloud-workspace-id` are the alternative. Other credentials such as `ANTHROPIC_API_KEY` outrank these settings, so she should confirm with `ant auth status` that `Google Cloud` is active.